**I've been on the 0.x releases of the C# Anthropic.Bedrock package for months and figured 1.0.0 was just a renumbering. Can I bump it without a second look?**

Take that second look, because 1.0.0 carried a breaking change. Version 1.0.0 of the Anthropic C# SDK's Anthropic.Bedrock package was released on 2026-10-21 and added support for the new API version 2026-10-21. That one item was listed both as the release's feature and as its breaking change. The API version identifier, 2026-10-21, happens to match the release date of the package. The preceding release was 0.14.0 (2026-10-14), so moving from it or any earlier 0.x version to 1.0.0 or later crosses the breaking change. Test your application after upgrading.